**Design note: one Plugin inventory across linked organizations**

**Goal.** A company with a parent organization and several child Claude Enterprise organizations wants a single inventory of Plugins, built on the Claude API endpoint `GET /v1/organizations/plugins`.

**Credential.** The endpoint accepts an Admin API key with `read:plugins` or `read:org_audit`, or a Compliance Access Key with `read:compliance_org_data` (that last scope only while the Compliance API is enabled). Reading a child organization narrows the choice. It takes a `read:org_audit` or `read:compliance_org_data` key created for all of the parent's linked organizations. Any other key, including one with only `read:plugins`, may name just its own organization and receives a 404 for another.

**Selecting a child.** The service sets the `organization_id` query parameter to the child's UUID or `org_`-prefixed ID, and the response then describes that child in place of the organization the key was created in. When the key has no organization of its own, `organization_id` is mandatory on every call.

**Error handling.** A 400 signals a configuration mistake: the value is neither a UUID nor an `org_` ID. A 404 means that the organization is not a child of the key's parent or that the Plugins API is not available there. The API is limited to Claude Enterprise and excludes Claude Platform (Claude Console) organizations and those with HIPAA readiness enabled.

**Request budget.** The limit of 300 requests per minute attaches to the organization the key was created in, or to the parent if the key has no organization. Switching `organization_id` therefore does not open a new allowance, and other Plugins API `GET` and validation requests count against the same total. The service paces all children from one shared counter.